**Q: What would the steps look like for turning a picture of a part into a CAD model with Claude?**

An image-to-CAD workflow built with the Claude API, meaning a predetermined series of steps that you write in code, has four of them:

1. Feed the image into Claude and ask it to describe the object.
2. Ask Claude to model the object with the CadQuery library, based on that description.
3. Create a rendering of the model.
4. Ask Claude to grade the rendering against the original image.

The fourth step can send work backward. If grading finds issues, the workflow loops back to the modeling step so they get fixed. Once the rendering passes grading, the workflow is done.